**I copied a Google Cloud example for registering an encryption key with Claude Platform and changed `type` to `"aws"`. Do I keep `key_name` and drop my AWS key in there?**

No, the AWS shape uses a different field. For a customer-managed encryption key (CMEK) in AWS KMS, `provider_config` identifies the key through `kms_arn`, and the value is the key's ARN, copied when you created it. `key_name` belongs to the Google Cloud and Azure shapes. With the Python SDK and the Admin API:

```python
import anthropic

client = anthropic.Anthropic()

external_key = client.organization.external_keys.create(
    display_name="<friendly-name>",
    geo="us",
    provider_config={"type": "aws", "kms_arn": "<key-arn>"},
)

print(f"id: {external_key.id}")
```

Keep the printed `id`, which looks like `ekey_<id>`, for the validate and attach calls that follow.